An aquarium hobbyist's desktop helper gets two sorts of request: "work out how much buffer a 200-liter tank needs" and "open the water-test log in my documents folder." The developer offers Claude both a bash tool on the user's computer and Anthropic's `code_execution` tool, and needs a rule for dividing the work.

On the Claude API the split follows where each tool runs. `code_execution` operates in Anthropic's sandboxed container, so it suits general-purpose computation such as the buffer calculation. A client-provided execution tool such as bash runs in an environment the developer controls, so it is the one for reaching the user's local system, files or data, such as the log. Supported models, `claude-opus-5-6` among them, can sometimes use the wrong tool, so the rule belongs in the system prompt:

```text
- Use the code_execution tool for general-purpose computation in Anthropic's sandboxed environment
- Use client-provided execution tools (e.g., bash) when you need access to the user's local system, files, or data
```